To trace how a quote moved through a negotiation, each revision gets five entries. One is a number and date that run in sequence on the same quote, with no new reference issued. Another captures the customer's request in the customer's own wording. A third lists old and new values for each changed line, a fourth gives the reason behind the change, and the last names the concessions that were requested and declined. Anthropic's Claude for Manufacturing plugin calls this the change record, defined in its `quote-build` skill.